Instructions written for one folder of a project may appear to have no effect early in a Claude Code session. That is expected when they live below the project root, since such files aren't loaded when the session starts and come in only on demand. Asking Claude to read some other file in that folder triggers the load of the subdirectory's `CLAUDE.md`.